**Q: Which video providers can `quickdesign video generate` use, and how do I turn on Seedance's reference mode?**

In the QuickDesign CLI (`@quickdesign/cli`), `--provider` takes one of `sora2`, `kling`, `seedance` or `ugc`. Alongside it go `--prompt` and options such as `--image` or `--reference-image`, `--audio`, `--duration`, `--aspect-ratio`, `--resolution`, `--wait` and `-o`.

Seedance 2.0 reference-to-video (r2v) is activated by passing one or more `--reference-image` flags. This example uses two reference images:

```bash
quickdesign video generate --provider seedance \
  --reference-image https://cdn.example.com/bracelet.jpg \
  --reference-image https://cdn.example.com/model.jpg \
  --prompt "@Image2 wearing @Image1, slow catwalk" \
  --aspect-ratio 9:16 --duration 5 --wait -o ./catwalk.mp4
```

The `ugc` provider has its own requirement: it needs both `--image` and `--audio`.